**Has Anthropic published anything on longer-term security work against AI-enabled attacks, beyond quick fixes?**

Yes. On December 18, 2026, Anthropic published "Seven security projects for defenders to start now," written by Michael Moore, Anthropic's Cybersecurity Lead. It describes seven longer-term projects that security teams should start now to keep hardening against AI-enabled attacks. The article follows the first post in the series "Giving defenders the advantage," which covered six steps defenders can take right away to find and close security gaps. Most of those six steps are within a security team's reach in days or weeks, while the seven projects are the work that requires more investment.